**Project-specific instructions that travel with the repository**

Suppose a team building on the Claude Agent SDK wants instructions that apply to one project, persist between sessions as a file, and are versioned alongside the project's code. The team also wants to keep the tool guidance and built-in safety of the `claude_code` preset, the Claude Code CLI's system prompt, and only needs to add to it. The method that matches is CLAUDE.md. Its reuse is per project; output styles are the file-based option that works across projects.